A privileged Claude API token, such as one with the `org:admin` scope, can be sent to a proxy or gateway by the `ant` CLI in two ways. One is the environment, when `ANTHROPIC_BASE_URL` names that intermediary; prefixing every command on the profile with `env -u ANTHROPIC_BASE_URL` closes it. The other is stored config, because a profile that already existed retains whichever base URL its first login used. That one is fixed after login by running `ant profile set base_url https://api.anthropic.com --profile admin`.